**Q: What separates "set up" from "open to everyone" for Signing in with Claude?**

Publishing for review. Signing in with Claude, a feature of the Claude Platform OAuth beta, lets people sign up for and log in to your product with their Claude account. You begin by setting up your OAuth app, your product's registration with Anthropic, for sign-in. Next you give people an entry point: they can sign up from your connector, or they can sign in from your product. To open the app to any Claude user, you have to publish it for review, so plan for that step ahead of a public launch. The beta might not be suitable for production use.